# Code review: shared tool properties in a Claude API browser agent

A pull request added a helper that copies the same optional properties onto every entry in a Messages API `tools` array. The array includes the browser use toolset, the wait tool and web search. The browser entry came out like this:

```json
{
  "type": "browser_toolset_20260801",
  "allowed_callers": ["code_execution_20260120"],
  "configs": {
    "javascript_exec": {
      "enabled": true,
      "cache_control": { "type": "ephemeral" }
    }
  }
}
```

**Caller list.** `allowed_callers` limits who may call a tool and underlies programmatic tool calling from sandbox code. This toolset, like `computer_toolset_20260801`, accepts nothing but `["direct"]`. `mcp_toolset` doesn't support the property at all.

**Breakpoint position.** `cache_control` marks a prompt-cache breakpoint at a tool definition. All tools support it, but on these two toolsets it belongs on the entry, outside the per-member `configs`. The corrected entry is:

```json
{
  "type": "browser_toolset_20260801",
  "allowed_callers": ["direct"],
  "configs": {
    "javascript_exec": { "enabled": true }
  },
  "cache_control": { "type": "ephemeral" }
}
```

**Wait tool.** The helper must also skip `wait_20261101`, which is part of async tools. The API answers with a 400 error if that tool carries `strict`, `defer_loading`, `allowed_callers`, `input_examples` or `eager_input_streaming`. Its one supported property of the six is `cache_control`.

**Planned examples.** A follow-up proposes attaching `input_examples`, the sample input objects that show Claude how to call a tool, to every entry. None of these three qualifies. Web search is a server tool, and server tools lack the property. The browser toolset, the computer toolset and the wait tool are excluded too. User-defined tools and the remaining Anthropic-schema client tools can have examples.